`Error: stream-json input carried over 256M characters with no newline` is a Claude Code command-line error about input in the stream-json format. Claude Code fails with it when that input runs past 256M characters and no newline has appeared. The figure in the message measures a stretch of input that has no line break in it.